Six different habits in a delivery-fleet dispatch agent on Claude Fable 5.1 alter what was already sent, and the developer is about to tackle them in the order they were found.

On this model, preserved thinking ties each `thinking` block to the system prompt, tools and messages before it, so such edits can cost reasoning. Assign every cause a severity tier before planning the work:

| Tier | Meaning | Example |
|---|---|---|
| 0 | Fine (not an edit) | A retry |
| 1 | Accidental | A date re-rendered into the system prompt |
| 2 | Fixable | The tool set changed mid-conversation |
| 3 | Recurring | Rolling truncation |
| 4 | Stop | Pruning old tool results to save cost |

Tiers 0-2 are one-time fixes: once applied, the harness stops breaking. Tiers 3-4 keep costing on every conversation that reaches them, so those are the ones to measure before deciding.